The suspect scope of a nonconforming condition can rest on five bases: `single_part`, `lot`, `production_run`, `production_window` or `widened_incomplete_traceability`. A nonconformance report in the claude-for-manufacturing plugin picks one of them in the required enum `scope_basis` and states in `traceability_complete`, also required, whether traceability is complete. The quantity those fields describe covers the whole scope rather than only the parts found, and the plugin's NCR contract stores it in `qty_suspect`.